A museum's audio-guide team has written an agent definition with a long system prompt. Spelling it out as command-line flags has become unreadable, and the developer already has the whole definition saved as `guide.yaml`.

The `ant` CLI, Anthropic's command-line tool for the Claude API, accepts a full request body in JSON or YAML on standard input (stdin). The body has to be ready when `ant` starts, and three shell forms provide that: file redirection, a heredoc (inline text up to a delimiter), and a here-string (`<<<`, available in bash and zsh).

```sh
ant beta:agents create < guide.yaml

ant beta:agents create <<'YAML'
name: Audio Guide
model: claude-opus-5-6
YAML

ant beta:agents create <<<"$body"
```

Redirection fits the saved file, and the here-string fits a body held in a variable. All three examples create a Claude Managed Agents agent, a beta resource under `beta:`.